A people operations lead types two questions in one afternoon without naming a state. One concerns a single technician's breaks; the other concerns a break policy for the whole company.

The wage-hour-qa skill in Anthropic's employment-legal plugin (anthropics/claude-for-legal) tells Claude how to settle the jurisdiction first. When none is given, Claude asks, or it answers for the state with the most employees and notes that it did so.

The two questions then diverge. For the technician, a specific employee, the relevant jurisdiction is where that person works. For the policy question, Claude looks at the jurisdictional footprint, the list of places where the company has employees, picks the jurisdictions most likely to be the most restrictive on the issue at hand, and researches those.